An auction house has an agent research the provenance of antique clocks, at up to $25 per lot. Its developer formats the limit the way prices appear in the catalogue, as `"25.00"`, and the value is rejected.

Session budgets in Claude Managed Agents (beta) do not accept decimals. The `amount` inside `max_list_cost`, the spending cap, has to be a whole number of US cents written as a string, greater than zero and free of leading zeros. That rules out `"25.00"`, `"0"` and `"02500"`. Twenty-five dollars is `"2500"`, as in this Python SDK call:

```python
session = client.beta.sessions.create(
    agent=agent.id,
    environment_id=environment.id,
    budget={
        "type": "limit",
        "max_list_cost": {"amount": "2500", "currency": "USD"},
    },
)
```

The quotation marks stay. The amount is a string instead of a number so that no float rounding is ever applied to the cap.